An online furniture retailer is moving its review-digest service from an on-premise cluster to a managed Kubernetes offering. The developer wonders whether pod authentication to the Claude API must be redesigned from scratch after the move.

The mechanism stays the same. Workload Identity Federation (WIF) relies on something native to Kubernetes: the pod receives a projected service account token, and the cluster API server acts as the OIDC issuer. Every distribution uses it. What differs is where the issuer URL comes from:

- On AWS EKS, Google Cloud GKE or Azure AKS, the issuer URL is provider-managed.
- On any other distribution or managed provider, use the issuer URL that the cluster reports.
- On a cluster running SPIRE, the SPIRE OIDC Discovery Provider is the issuer rather than the cluster API server, and the WIF with SPIFFE setup applies.

The retailer should check for SPIRE first, then look up the new issuer URL.